**Finding information in a retrieved Managed Agents agent**

Code that parses an agent fetched from the Claude API's beta Get Agent endpoint finds identifying values in `id`, `name`, `description`, `type` and `version`. The timestamps are in `created_at` and `updated_at`, alongside `archived_at`. The rest sits in `model`, `system`, `tools`, `skills`, `mcp_servers`, `multiagent`, `execution_identity` and `metadata`. In the example 200 response, `null` is the value of both `archived_at` and `multiagent`, while `{"type": "service_account"}` is the value of `execution_identity`.